**A claude.ai chat disappeared from our Compliance API results well before our organization's retention period was up. Is the setting broken?**

Check first whether a user deleted it. Chat, file, and project content from claude.ai follows your organization's retention policy unless a user deletes it sooner, so early removal is expected in that case. The policy lives in claude.ai on the **Data and privacy** page under **Organization settings** (https://claude.ai/admin-settings/data-privacy-controls). That setting also reaches beyond chats. If you set a finite custom conversation retention period there, the Compliance API's local session transcripts, from apps such as Cowork and Claude Code on users' machines, are stored for that period instead of their 6-year default.